**Scope of the `--dangerously-load-development-channels` bypass**

`--dangerously-load-development-channels` bypasses the Claude Code channel allowlist one entry at a time. Channels are MCP servers that push events into a session, and during the research preview each must be on the approved allowlist to register. The bypass covers only the entries passed to the development flag itself. Adding `--channels` to the same command doesn't spread the bypass to the entries listed under `--channels`.